"I can sign in, so why can't I see the company's Claude?" writes a mobile developer at a dog-walking marketplace. She is on the train, using her phone's data plan. Her personal Claude account opens fine, and so does the organization of a nonprofit that she volunteers for.

That pattern matches a Claude Enterprise IP allowlist (beta), a list of IP ranges from which the organization's covered apps may be used. The block applies only to that organization. Blocked users can still sign in and use a personal account or other organizations.

Phones on mobile data, home Wi-Fi, and laptops off the VPN stay blocked until they connect through a listed network. She regains access by joining a network whose public address is on the list, such as the company VPN if an owner has listed it.